A third-year student at a family law clinic has finished a letter to her client and pauses at the bottom. She isn't a lawyer yet, so she is unsure how to sign.

The client letter template in the `status` skill of the legal-clinic plugin, from Anthropic's anthropics/claude-for-legal repository, closes with this block:

```markdown
[Student name]
Law Student, Certified Legal Intern
Under the supervision of [Supervising Attorney]
[Clinic name]
```

The student is identified as "Law Student, Certified Legal Intern," and the supervising attorney is named. The template wording may not be enough everywhere. The skill says to check the jurisdiction's student practice rule for required law-student sign-off language, because some jurisdictions require specific forms. Before using the block that `/legal-clinic:status client` drafts, she should compare it with the rule where her clinic practices.